"Analyze campaign performance" is a Claude Academy use case for marketing work in Claude, and it takes about 10 minutes. The user supplies campaign data, such as impressions, clicks, conversions and spend across social, search and email. Claude analyzes that data to identify the best and worst performing channels and then gives specific recommendations for reallocating budget in the next quarter.